The session resources API in Claude Managed Agents (beta) lets you attach a file to a session that already exists. You supply the session ID, the type `"file"` and the ID of a file uploaded through the Files API. The response is a resource whose `id` is the value needed for deleting it later. In Python:

```python
resource = client.beta.sessions.resources.add(
    session.id,
    type="file",
    file_id=file.id,
)
print(resource.id)  # "sesrsc_01ABC..."
```